A greenhouse-monitoring agent polls sensors through tools, and its backend rebuilds the conversation before each request: it drops blank blocks and shortens old readings. On Claude Fable 5.2, both habits have to stop.

Send every `thinking` block back unchanged on each turn, empty ones included. In a tool-use loop, they go back with the tool results.

Keep the history append-only as well. Editing earlier messages, rebuilding `system` or `tools`, or compacting on the client invalidates the thinking blocks that follow the changed content. A later request that sends one back to Claude Fable 5.2 gets a 400 error, or the API drops the block if `prefix_mismatch_behavior` is `"drop_block"`.

Because this backend builds the `messages` array itself, the developer should run Anthropic's test for edits to earlier turns against `claude-fable-5-2` and fix every `prefix_binding_mismatch` entry.